Counsel at a company that develops its own AI models suspects a new law asks more of those who make the technology than of those who only use it. She also wants to be sure none of the company's projects brushes against an outright ban.

The reg-gap-analysis skill, part of the AI Governance plugin in Anthropic's claude-for-legal repository, has Claude research both questions. For builder contexts, where the company develops or provides the AI system, Claude checks whether the regulation has model-level obligations such as technical documentation, training data transparency, copyright compliance and systemic-risk testing.

For prohibited-practice categories, which are outright bans on specific AI capabilities or uses, Claude checks any entry in the use case registry (the company's record of the AI it runs) that might touch them. Such a use case is flagged as critical regardless of enforcement date.